Before booking a maintenance window, the operations engineer for a fitness-tracking app wants a checklist of what must be ready so that the company's agent servers can send alert messages. The app's coaching agents run on three self-hosted Claude Managed Agents servers.

Two things are needed. First, the installed release must include risk detection, the feature that emails alerts about high-risk sessions and paused agents, so all three servers get upgraded before anything else.

Second, an SMTP server has to be available. It must offer STARTTLS, and its certificate must be one that the Claude Managed Agents server trusts. A certificate from the company's own certificate authority is acceptable once the server is configured to trust that authority. The network path also counts: the server must reach the SMTP server directly on port 587, unless `mail.port` names another port. Setting that value to `465` stops the server from starting.